**Q: What's the quickest way to watch Claude stream an answer with web search turned on via Foundation Models, without building any UI?**

Run `Examples/ClaudeExample` from the `anthropics/ClaudeForFoundationModels` repository on GitHub. It is a complete command-line target for Claude for Foundation Models, the beta Swift package that makes Claude a provider in Apple's Foundation Models framework. The program streams one chat turn to your terminal. Adding the `--search` flag enables server-side web search for that turn, which gives you both things you asked to see. Check your machine first, because the example needs a macOS 27 host to run, and macOS 27 is in beta.